**Q: No API credits offer anywhere in my billing settings. What am I missing?**

Start with timing. The offer for monthly Claude Platform API credits appears only once you've spent seven days on an eligible plan. The rollout was also spread over a few days, so some accounts were reached later than others.

Past seven days, check two things:

- **Plan:** it has to be Max, Ultra, or Team.
- **Role:** on Max or Ultra you must be the subscriber, and on Team a Primary Owner or Owner. Linking also requires the Owner, Admin, or Billing role in the Claude Console organization.

Look on claude.ai in a web browser, even if you subscribed on iOS or Android. Should everything check out and the credits still not show, contact support.